**Q: We broker logins through Keycloak, and the `azp` value in our tokens isn't the gateway's own client ID. Can the Claude apps gateway accept it anyway?**

It can, if you list the value. `azp` is the token's authorized-party claim, and the Claude apps gateway accepts its own `client_id` there. The optional `additional_authorized_parties` key in the `oidc` block of `gateway.yaml` names extra `azp` values to accept beyond `client_id`. It exists for Keycloak broker flows and token-exchange flows.

```yaml
oidc:
  client_id: claude-gateway
  additional_authorized_parties: [keycloak-broker-client]
```

Replace `keycloak-broker-client` with the value your tokens carry. You don't need to repeat `client_id` in the list, since the entries are additions to it.